Consider a developer who must POST to a path on the Claude API that is undocumented, and who wants the call authenticated and retried like any other. The client from the Anthropic Ruby SDK can make that call itself. Give it the HTTP method, the path, and the query, headers and body, through its `request` method:

```ruby
response = anthropic.request(
  method: :post,
  path: '/undocumented/endpoint',
  query: {"dog": "woof"},
  headers: {"useful-header": "interesting-value"},
  body: {"hello": "world"}
)
```

In this snippet, `anthropic` is an instance of `Anthropic::Client`.